Once the question-and-answer rounds of a math-proof siege run are over, the results still have to become one written document, proof.md. The work passes through a draft, refinement passes, a selection step, a commit wave of workers and a finalize step, lettered (e) through (i). It starts whichever way the loop stopped: the judge's conclusion was accepted (CONCLUDE), the plan step failed three times (TAIL), or the last permitted round, MAX_ROUNDS, finished. The `/math-proof:siege` skill in Claude Code calls this sequence the proof tail.